Wanting zero data retention (ZDR) or Enterprise Frontier Safeguards (EFS) for Claude on Amazon Bedrock changes the starting point for linking: begin from AWS. The usual route is to enter the account's ID in Anthropic's Verification Portal, where organizations request Anthropic's programs. The kind of linked cloud account involved is the AWS account, and the same kind also serves Claude Platform on AWS. A company seeking ZDR on Amazon Bedrock for its own use asks its Anthropic account team about the first step.